When an agent spawns session threads, two details describe what it can spawn, and the Anthropic Terraform provider's `anthropic_beta_agents` data source reports both. The saved agents available to it, each resolved to a specific version, appear in an Attributes List named `predefined_agents`. Whether it can define unsaved inline agents at spawn time appears in `inline_agents`. These two read-only attributes form the `enabled` block of the `subagents` setting:

```text
items.multiagent.multiagent_20261001.subagents.enabled.predefined_agents
items.multiagent.multiagent_20261001.subagents.enabled.inline_agents
```